**Three routes around a permission check, and how sec-default treats each**

Claude Code's `sec-default` mod holds permission verdicts on `tool.check` against plugins a person installs. A plugin might reach the same result by other routes, which the mod handles differently.

| Route | Treatment |
| --- | --- |
| Allowing at `tool.judge` | The allow never takes the classifier's place. |
| Allowing its own `$.agent.call` at `tool.judge` | It passes with no second run, apart from listed exceptions. |
| Carrying out the model's call through its own effects | It may not do so until the call is allowed; this is best effort. |

`tool.judge` fires where auto mode is about to ask its classifier, so an allow there could obtain what `tool.check` held. The mod guards it with the same two runs (the full chain, then the chain without the user tier) and under the same `allowModsToOverrideDenyRules` option. The event does not reveal what stands behind the ask, such as a server's ask rule or a classic hook's ask, so the guard applies at a dialog too. A deny holds over the plugin's ask, a built-in's or organization's verdict holds over its rewording, and its own deny stands. With no classifier verdict, its ask stands unless a host answers it or a ceiling caps the tool. A held block proceeds as the classifier's own, and the plugin's ask is not kept for it.

The `$.agent.call` pass is lost if the call repeats an unallowed call of the model's or another plugin's, writes or names a settings file, or writes a listed mod. An organization's `append` hook on `tool.judge` does not hold over that allow, though its `tool.check` and `tool.call` hooks do.

The third guard exists because a mod's effects open no dialog and ask no classifier. For the second route, and for a mod that means harm, the control is `allowManagedModsOnly`.